A robotics startup's workspace tool fails to remove one engineer's claude.ai project. The response reports a conflict, and the developer wonders whether half of the project has already vanished. The engineer had a thread in the project connected to her own computer.

In the Compliance API, available to Claude Enterprise organizations, Delete project returns 409 Conflict when a project in the new projects experience has a session that blocks the delete. The session of a thread connected to the owner's computer is one example of such a session. On this response the call deletes nothing, so the project, its sessions, and its attachments are untouched by that call.

The tool should report this 409 as "refused, nothing deleted by this call." That differs from a 429 or a 503 with no error code, which can come after some sessions are already deleted.